**Policy helpers and the Enterprise Admin Console**

A policy helper in a computer's Claude Code managed settings conflicts with the Enterprise Admin Console: that computer ignores the console. Listing your organization's ID in `forceLoginOrgUUID` or `allowedAdminConsoleOrgUUIDs`, the settings used to keep managed settings beside the console, doesn't change this. Check for a policy helper when preparing computers where Claude Code in the terminal should follow console settings.